# Does your Claude parent organization need a second identity provider?

**Check eligibility first.** Multiple identity providers and split domains (one domain routed through several providers) are beta features. They require a parent organization enrolled in centralized management, on an Enterprise plan or Claude Platform. Every provider you connect carries its own single sign-on (SSO) and directory sync.

**Count applications, not tenants.** One SSO application, such as an Okta app integration or a Microsoft Entra ID enterprise application, is one identity provider, along with its SCIM provisioning if directory sync is used. A second application in the same tenant is a second provider. Each provider syncs at most one directory of users and groups.

**Match your situation.** The fictional Northwind Traders illustrates three cases:

- *Trying changes:* Okta Preview serves northwind-sandbox.com, and sign-in for northwind.com stays untouched.
- *An acquisition:* Contoso Partners keeps Microsoft Entra on contoso-partners.com while northwind.com uses Okta.
- *A staged migration:* the new provider runs alongside the old one, each domain moves when it's ready, and the old provider is deleted last.

**Consider what others will see.** Until group availability is available, every Enterprise child organization admin can see every synced group from every identity provider under the parent. Groups from a test provider like Northwind's Okta Preview are included.

The provider's name can be visible too. You choose it after selecting "Add identity provider" on the **Identity providers** tab, and it should be distinct and recognizable, for example "Microsoft Entra". If users at a domain can choose between two or more providers, the sign-in page can display the name to anyone who knows that domain, whether or not they have an account. To change it later, open the provider's page and select the pencil icon next to the name.